**First webhook ever, be gentle. What should my Flask app send back when a Managed Agents delivery fails verification, and what when it passes?**

Wrap the verification call in a try block. If `client.beta.webhooks.unwrap()` raises, return 400 with "invalid signature". Otherwise handle the event and return 204. In Python:

```python
import anthropic
from flask import Flask, request

client = anthropic.Anthropic()
app = Flask(__name__)


@app.route("/webhook", methods=["POST"])
def webhook():
    try:
        event = client.beta.webhooks.unwrap(
            request.get_data(as_text=True),
            headers=dict(request.headers),
        )
    except Exception:
        return "invalid signature", 400

    # dedupe on event.id, then handle event.data
    return "", 204
```

`request.get_data(as_text=True)` supplies the raw body that verification needs, and the client reads your `whsec_` secret from `ANTHROPIC_WEBHOOK_SIGNING_KEY`. Any 2xx status acknowledges a delivery.